Priyanka wants a chat bot that announces each new, edited or removed Claude Code team configuration, ideally with a diff of what changed.

The Claude Compliance API supplies the announcements but not the diff. It records the lifecycle of Claude Code managed-settings profiles under three types: `org_claude_code_managed_settings_profile_created`, `org_claude_code_managed_settings_profile_updated` and `org_claude_code_managed_settings_profile_deleted`. An update means the profile was renamed or its settings document was replaced.

```http
GET /v1/compliance/activities?activity_types[]=org_claude_code_managed_settings_profile_updated
```

Her bot can pass all three names in the `activity_types[]` array. The created and updated records refer to profile contents by identifier and version only, and the settings document is not part of the activity record. A message built from the feed can therefore say which profile and version changed, without showing the settings.